**Q: 4737 from Zoom OAuth, with a message about not finding the authentication. What now?**

The full message for Zoom OAuth error 4737 is "Can not find the authentication for the access token." Although the text mentions the access token, the cause given in the Zoom plugin's `oauth-errors.md` reference concerns the refresh token: it isn't found in the DynamoDB table. The Zoom plugin is the partner-built Claude plugin for planning, building and debugging Zoom integrations, kept in the anthropics/knowledge-work-plugins repository.

The recommended action is to contact Zoom and request to reauthorize the app. The reference lists no check of headers or parameters for this code, unlike errors such as 4706 or 4709.